**Claude Code's built-in tools for MCP resources**

Claude Code includes built-in tools that list and read MCP resources, the data (such as documents) that an MCP server offers. With them, Claude can find and read a resource itself, even though resources are normally something a person attaches. Attaching still has a purpose: it is how a person makes sure Claude has the resource. The same capability carries a warning for server developers, since anything Claude shouldn't read should not be put in a resource.